How many tokens does a whole document on disk take up? A developer of a veterinary clinic's scheduling software asked this about `CLAUDE.md`, a file in her repository that had grown for months. File size in kilobytes told her little about what Claude would see.

With the Anthropic Python SDK, a file is counted by reading it and supplying its contents as the content of a user message to `client.messages.count_tokens`. The result's `input_tokens` field holds the count.

```python
from anthropic import Anthropic

client = Anthropic()
resp = client.messages.count_tokens(
    model="claude-opus-5-6",
    messages=[{"role": "user", "content": open("CLAUDE.md").read()}],
)
print(resp.input_tokens)
```

Any other text file works by changing the path given to `open`. The figure applies to `claude-opus-5-6`: the Claude API's token counts are model-specific, so she should pass whichever model ID will be used for inference.